**Q: One of our engineers is in two groups in Claude Enterprise. One group has a plugin as Not available, the other as Available to install. The stricter one wins, I assume?**

It's the reverse. When a member belongs to several groups with different availability settings for the same plugin, the most permissive setting applies. From most to least permissive, the order is:

1. **Required**
2. **Installed by default**
3. **Available to install**
4. **Not available**

Your engineer therefore gets **Available to install**. If a third group of theirs had the plugin set to **Required**, that setting would apply instead.